**Q: Two business units, one Slack Enterprise Grid, separate Claude organizations. They share a channel. Where's the per-channel setting that lets Claude Tag work there?**

There isn't one. When a channel is shared across Enterprise Grid workspaces that belong to different Claude organizations, each with its own settings and plan, Claude Tag won't reply. It posts a refusal message instead, and no per-channel override changes that.

The related case has no per-channel override either. If all the workspaces sharing the channel belong to one Claude organization and **Respond in all channels** is on, Claude replies, but only with the access and settings on that organization's **Slack** page, and you can't override that for an individual channel.